**Removing the last SSO or last directory in a Claude parent organization**

The last connected SSO or last connected directory can be removed by turning it off, or by deleting its identity provider when another remains. Either removal switches child organizations that used directory sync to invite-only provisioning, where admins add users by invitation. If it was the last SSO, two more things happen: Require SSO turns off on every domain of the parent organization, and organizations that used just-in-time (JIT) provisioning also switch to invite-only. Multiple identity providers is in beta for parent organizations enrolled in centralized management, on Enterprise plans and Claude Platform.